A finance systems analyst at a manufacturer would like the company's business management software to post timed alerts into chat and let managers sign off on requests there. He asks whether any official example covers that ground.

The Zoom plugin's Team Chat samples reference, in Anthropic's knowledge-work-plugins repository, lists `zoom-erp-chatbot-sample` at github.com/zoom/zoom-erp-chatbot-sample. It describes the project as an Enterprise Resource Planning (ERP) integration with scheduled alerts. Four features are listed: Oracle ERP API integration, scheduled notifications using cron (time-based job scheduling), approval workflows, and threaded conversations.

Scheduled notifications match the analyst's timed alerts, and approval workflows match the sign-offs. The reference recommends this sample for enterprise integrations and workflows, and its overview table marks it as a Node.js project of Advanced complexity.